**To save space I store only the text and tool calls from Claude's replies, then resend them. Could that affect thinking when I use `budget_tokens`?**

It can turn thinking off. With extended thinking (thinking type `"enabled"`), the final assistant turn of your request has to start with a thinking block. If your storage dropped that block, the Claude API serves the request with thinking off.

One other case has the same result: a prefilled response, where you supply the beginning of the assistant's reply, is served without thinking on models that accept prefill. Outside those two cases, a model with extended thinking, such as Claude Haiku 4.5, thinks at the start of each assistant turn. Save the thinking blocks along with everything else.